**Lab report: four schedules for the same two changes in a Claude Sonnet 5 triage agent**

**Question.** An issue-triage agent on the Claude API needs to switch effort and gain a tool. Both changes break the prompt cache, the stored prefix that later requests read instead of rewriting. Does timing matter?

**Setup.** Anthropic ran Claude Sonnet 5 with the 5-minute cache and compaction, which summarizes the context once the prompt passes a trigger (80,000 tokens here). Costs came from the `usage` fields at list prices. Three arms of five sessions ran on August 24, 2026, and a fourth of six sessions on August 25.

| Arm | Cost per session |
| --- | --- |
| Default effort throughout, no changes | $0.81 |
| Low effort first, changes at requests 12 and 17 | $0.95 |
| Low effort first, both changes on the first request after the first compaction | $0.75 |
| Low effort first, both changes on the request that triggered that compaction | $0.92 |

**Reading the results.** One request of difference in timing separated $0.92 from $0.75. On the triggering request, the summarization pass had to write the 81,000-token context to the cache rather than read it, costing $0.21 instead of $0.04. The post-compaction arm beat the no-change arm because of its early low-effort requests and some second compactions in the no-change arm, not because of caching.

**Related result.** An October 20, 2026 test on Claude Fable 5.1, Claude Opus 5.5, Claude Sonnet 5.5, and Claude Haiku 5.5 found that a top-level effort change on a 101,000-token conversation kept only the 20,000-token system prompt and rewrote 81,000 tokens, while a per-message effort change rewrote none.